**Passing user-submitted comments through a tool**

*My custom tool returns whatever customers typed into a feedback form. It's only a string, so there's nothing to check before Claude's code gets it, right?*

A string can still be dangerous. With programmatic tool calling on the Claude API, your user-defined tool is called by code that Claude runs in the code execution container (`code_execution_20260120` or later), and the result comes back to that code as a string. Such a string can hold any content, including code snippets or executable commands that the execution environment might process. If the output ends up interpreted or run as code, you have a code injection risk. Validate results before use whenever a tool accepts user input, as yours does, or returns data from external sources.